Golden Hour, one of the themes in the theme-factory skill in Anthropic's anthropics/skills repository, assigns Warm Beige and Chocolate Brown to backgrounds and text. Warm Beige has the hex code `#d4b896` and is meant for neutral backgrounds. Chocolate Brown has the hex code `#4a403a` and is meant for dark text and anchors.